**Q: Our default domain policy for Claude Desktop's built-in browser is `block`, so I assumed the blocked list was ignored. Now Claude can't open a site that we allow. Why?**

The blocked list isn't ignored in that mode anymore. In Claude Desktop v19.9903.0 (2026-12-10), the third-party (3P) setting `builtinBrowserBlockedDomains` began applying also when `builtinBrowserDefaultDomainPolicy` is `block`. A site that you allow can therefore still be stopped if it appears on the blocked list. Open `builtinBrowserBlockedDomains`, look for the site that Claude can't open, and remove it from the list. While you're there, check for old entries that overlap with other sites you allow, since they apply under `block` too.